Fallback, in the context of Claude Fable 5.2 (`claude-fable-5-2`), means retrying a request on another Claude model. It is a way for an application on Claude Platform to handle a classifier refusal, which is a case where a classifier declines the request. Claude Platform treats the two ideas together as one topic, refusals and fallback: handle the refusal, then retry elsewhere in the Claude lineup.